Dana administers a Claude for Enterprise organization that has already enabled HIPAA. Her developers want to work in the Claude Code CLI and in the Code tab in Claude Desktop, and a colleague insists that their agreement with Anthropic cannot reach those sessions until Anthropic stops storing prompts altogether.

The colleague is thinking of Zero Data Retention (ZDR), and it is not the only route. A Claude for Enterprise organization that has enabled HIPAA can bring local sessions in the Claude Code CLI and the Code tab in Claude Desktop under its Business Associate Agreement (BAA) without ZDR. The condition is that the unified HIPAA configuration, or the earlier (local mode) one, has been applied.

Dana should check that one of these configurations is in place. An organization that lacks the HIPAA configuration still needs ZDR for BAA coverage of Claude Code.